**Q: If I set up my weekly report last month, is Claude going to ask me all the same questions again when I run it?**

It shouldn't. The report-pack skill in Anthropic's Small Business plugin, from the anthropics/knowledge-work-plugins repository, tells Claude to check the saved report definition first on every run and never to re-interview you about a pack that is already saved. A pack is your custom recurring report, and its definition is stored by a companion skill called `report-builder`. A brand-new pack gets one confirmation from you before it runs. After that, the saved definition is reused without another interview. The skill's reasoning is that asking someone to describe a report they defined last month is the fastest way to make the command feel broken.